**Q: I'm new to Claude and my team lives in Slack. Is there any way to hook the two together?**

Yes. The Claude marketplace on claude.com lists a Slack connector, which links Claude to Slack. Its listing sums up the purpose in one line: "Send messages, create canvases, and fetch Slack data." In practice, that means Claude can post a message in Slack, make a Slack canvas, and pull information out of Slack to use as context. The listing page has an "Add to Claude" button for the connector.